Prefetching is a latency technique for tool-using agents on the Claude API. It applies when the opening tool calls of a task are predictable. The application runs those tools itself before making the first model call, then places their results in the first user turn. Claude begins with the data already in its input, so the model calls that would have requested it drop out of the loop.